# How to keep an `events/stream` subscription healthy

Push delivery in the MCP Events extension (SEP-3415, created 2026-10-05, Final) uses `events/stream`, a long-lived request that delivers events as notifications. These steps follow the design as accepted, and the current MCP specification is authoritative for later changes.

1. **Suggest a heartbeat interval that fits the client.** The heartbeat is a periodic message on the stream. A client on a flaky network wants to notice disconnects sooner, while a mobile client wants fewer wake-ups. An intermediary that closes idle connections may also sit on either side.

2. **Honor the interval that the server grants.** The client only suggests, and the server's answer is authoritative, because the server wants to bound the work it spends on idle streams. Webhook TTLs follow the same suggest-and-grant pattern. A fixed interval was rejected since it suits none of these parties.

3. **Use each heartbeat for both of its jobs.** It shows liveness, and it advances the cursor, the opaque value used for resuming. Only the second job is specific to Events. Liveness may move to the core protocol.

4. **Keep the cursor that the heartbeat carries.** Otherwise a long quiet stretch leaves a cursor older than the upstream's retention window, and the client gets a spurious `truncated: true` though no event occurred. Carrying the cursor on the heartbeat adds no traffic. Webhook subscriptions get the same benefit from the refresh response, and poll from empty results.

5. **Prepare for a burst on reconnect.** A stale cursor can bring a large backlog onto the stream. This is a known gap: unlike poll, which has `maxEvents` and `hasMore`, push has no protocol-level bound. TCP backpressure and server-side pacing are the present controls, and a credit-based extension could be added later without breaking the protocol.